Claude Cowork can access local folders, a capability that Claude Chat does not have. It reads and writes files right where they sit on the user's computer, so there is no upload step before the work and no download step after it. When the user gives Cowork a folder, the output is saved next to the inputs. A spreadsheet built from a folder of inputs, for example, ends up alongside those inputs.